Twenty cents per million tokens is a price shared by models whose base input rates differ by a factor of two. Claude Fable 5.2 and Mythos 5.2 apply a 0.025x multiplier, Claude Opus 5.6 and Opus 5.5 apply 0.05x, and all four land on $0.20. Claude Sonnet 5.6 and Sonnet 5.5 come in lower at $0.10, while Claude Fable 5.1 and Mythos 5.1 come in higher at $0.25. These figures are the cost of a prompt cache hit, meaning a read of previously stored prompt content.